The box-office manager of a large conference has questions that cross several parts of his event system: how tickets are moving, who is attending, and how entry is controlled. His data sits on the ADITUS Evo platform, and he would like to ask about it in ordinary sentences.

The ADITUS Evo MCP connector, which can be added to Claude from the Claude marketplace, is built for this. It connects AI assistants with the platform, and its listing says that it enables natural-language access to five areas:

- event operations
- attendee analytics
- ticketing
- access control
- real-time business intelligence

Natural-language access means that he phrases a request conversationally and the assistant reaches the platform through the connector. His ticket questions fall under ticketing, his attendance questions under attendee analytics, and his entry questions under access control.